`marketing-claims-review`, a skill in Anthropic's claude-for-legal product-legal plugin, tells Claude to identify the substantiation that the specific claim requires: who measured it, when, the sample size and whether the basis is apples-to-apples. Confirming that some substantiation exists on file is not enough. Implied claims and comparative claims are to be flagged for heightened scrutiny. The skill also says to verify that standards are current, noting that endorsement and review guides have been updated recently and continue to evolve.